After twenty minutes clicking through the tenant admin portal, Priya still cannot find the switch that blocks other agencies' accounts on her network, and she is about to open a ticket asking for it to be turned on.

No such switch exists. Tenant restrictions, the Claude for Government feature that limits which tenants a network can reach, have nothing to enable on the Claude for Government side. The presence of the `Anthropic-Allowed-Tenant-Ids` header on a request is what activates the restriction. Priya's real task is on her agency's proxy, which has to inject that header with the allowed tenant IDs.

Two consequences matter for her rollout plan. The restriction takes effect the moment the proxy begins injecting the header, so the proxy change is the go-live. It also applies only to traffic that passes through that proxy.